At a small consultancy, half the developers get a `422` mentioning `Input tag 'advisor_20260301'` on their requests, and the other half work normally. Everyone connects Claude Code through the same LLM gateway, a proxy in front of the model provider.

The gateway or its upstream is rejecting the advisor tool entry in `tools` as an unrecognized tool type. Before v2.1.280, Claude Code didn't retry this rejection. From v2.1.280, it retries once without that entry and its `anthropic-beta` value. It recognizes the rejection by a `400` or `422` response whose message names the tool type after `Input tag`. Later requests to the same base URL omit both parts, and `/advisor` is unavailable until Claude Code exits. The affected developers should update to v2.1.280 or later, and the gateway should keep the `Input tag` wording intact in the error message.